**My friend on Claude Ultra got extra guest passes for the 2026 holidays. I'm on Max and see nothing yet. What are the requirements?**

They may simply be on the way, as the passes arrive over the first few days of the Holiday 2026 promotion. Max subscribers get 1 extra guest pass (a trial of Pro for a friend) and Ultra subscribers get 2. You must have subscribed for at least 31 days, and canceling then buying again restarts that count. You also need to pay on the web and not be billed in the EU, UK, Switzerland, Norway, Iceland, Liechtenstein, South Korea, Brazil, Israel, India or Indonesia. Moving from Pro to Max or Ultra during the offer brings that plan's extra passes too.